Anthropic's EvenUp case study lists the results that the personal injury AI company reported with Claude. Documents were drafted in minutes, down from 8 to 15 hours of skilled work per case. Settlement offers rose 300% for firms presenting the full damages picture with cited evidence. Case discovery response time dropped from 5 hours to 30 minutes, and drafts showed 16% greater completeness with fewer missing records. A lead case manager at a national personal injury firm said they were "seeing demand output that is 3x over what we've produced internally."